**Q: I heard the California quote on Anthropic's government page says AI shouldn't replace government workers. Is that accurate?**

That matches it closely. Anthropic's Claude for government page carries a testimonial about California, with no speaker named, that says: "AI should not replace the human work of government; it should help our workers move faster, solve problems more effectively, and deliver better results for Californians." The same testimonial opens by describing how the technology is to be used: "We're about using [Anthropic] technology the California way: responsibly, transparently, and in service of people." The bracketed company name appears that way on the page.